Three hosts at a cinema chain use the same connect token for the MCP tunnel that gives Claude Enterprise access to showtime data. The token has leaked, and the developer wants to know what staff will notice once it is shut off, and whether to pause until existing connections drain.

Revoking a connect token affects everything that uses it: each cluster or host on that token disconnects and stays disconnected until it receives a new one. For the cinema chain, that means all three hosts need a new token, which the Owner creates under **Connect tokens** and the engineer deploys.

No pause is needed. Once the revoke succeeds, the team goes straight on to checking the tunnel's certificates and tokens, without waiting for the revoked token's open connections to end.